The same unreadable datasheet produced two different outcomes in an electronics-sourcing tool. When the main agent opened it, price lookups kept running. When a helper agent opened it, that helper's lookups ended immediately.

Thread type explains the difference. In Claude Managed Agents (beta, header `managed-agents-2026-04-01`) with async tools, agents call tools from scripts. If the Messages API can't accept an image, a document, a URL or a file, an `exhausted` error can result (a `session.error` whose `retry_status` has the type `exhausted`).

On a subagent's thread, that error isn't a stop: the server ends the thread's scripts and closes their calls, writing results with `is_error` set to `true`. On the primary thread, the error is a stop instead, and after most stops scripts stay open and accrue runtime while they work. The handler should branch on which thread reported the error, and interrupt the agent if leftover primary-thread scripts should end.